**A recorded draft is not a sent email**

A sales operations manager counts drafted emails in her company's telemetry as outreach sent through Claude in Outlook. One rep objects: he discarded half of those drafts.

The rep can be right. The Claude for M365 add-in records a tool input when the tool starts and sends it to the custom OpenTelemetry collector (available to Claude Enterprise organizations and direct-provider deployments) when the tool's span, its trace record, ends. The input therefore arrives even if the user then declines the change the tool asks to make, or never sends the draft. Its presence shows what Claude passed to the tool, not what the user accepted.

A second case affects her counts. If the task pane closes while the tool is still running, the add-in tries to send the span on a best-effort basis, and that span and its log record have no `tool.success`.